**Reporting switch costs without making a decision**

Some hooks exist just to tell the user what a model change will cost, with no wish to refuse or question it. In Claude Code, such a hook outputs a one-field JSON object, `{"systemMessage": "..."}`, and finishes with exit code 0. This works because the user sees that text regardless of the decision reached about the change. The rule applies to the `systemMessage` field returned by PreModelSwitch hooks, which fire before a user- or client-requested switch in v2.1.251 onward.